The person working with Anthropic's single-agent-loop-kit skill reads a plan, while the details of each agent are kept in a separate backing record. That record has fourteen columns (`agent`, `owner`, `prompt`, `tools`, `invoked_by`, `returns`, `talks_to_user`, `context_read`, `traffic`, `chains_with`, `evals`, `verdict`, `evidence`, `confidence`) and a row for every agent found. Cells stay on a single line, with semicolons between items. During the audit step, Claude starts it from the skill's `templates/inventory.tsv` and saves the copy in the repo as `single-loop/inventory.tsv`.